**Worked example: finding the hooks with the lowest CPA**

Suppose a creative strategist uses Lena, the Claude marketplace plugin by Extuitive for Meta advertising, to learn which videos perform best. She starts with a prompt suggested in Lena's listing: "Which hooks drove the lowest CPA in the last 30 days?" CPA stands for cost per acquisition.

The question needs two kinds of information. The first is performance data. Lena reads CPA live from Meta Insights, along with spend, ROAS (return on ad spend), CTR (click-through rate), conversions and purchase value. She could look at the account, campaign, ad set or ad level, and break results down by age, gender, country, placement, device, hour or dynamic creative asset.

The second is a description of each video. For any video, Lena supplies the spoken and on-screen hook, transcript, overlay text, CTA (call to action), offer, message angle, awareness stage, proof types and pacing. The listing says these attributes can be connected to performance to see which hooks, formats and angles win.

Her follow-up questions draw on Lena's index, which holds every image and video in her library, whether uploaded or already running in her ad accounts. To search by what a creative shows, she tries another suggested prompt: "Find every video where the product appears in the first 3 seconds." She could also search by what a creative says or filter by visual tags. With a winner identified, "Find look-alikes of my best-performing ad" asks Lena for similar creatives.